A solo developer feeds dozens of long conversations into a job that rewrites his coding assistant's memory. When it finishes, the input count looks surprisingly small, and he suspects most of the conversations were skipped.

A small number there does not prove that. In the Claude API's Dreams API (beta, header `dreaming-2026-04-21`), the job is a dream, and its `usage.input_tokens` counts only the input tokens that were neither read from nor written to the prompt cache. Cached input is reported elsewhere, in `cache_read_input_tokens` for reads and `cache_creation_input_tokens` for writes, so he needs to look at all three fields to see the input side. The fourth field, `output_tokens`, is the number of tokens the model generated for the dream. All four counts are settled once `status` is `completed` or `failed`.